A chief operating officer has to explain to her leadership team where an AI agent for office work would pay off. She wants categories she can present and at least one concrete time figure.

Anthropic's deployment guide says the value of Claude Cowork, its desktop product for agentic knowledge work, shows up for business leaders in four places: speed, quality, scale, and capacity for work that was not being done.

On speed, the guide claims work that took hours compresses into minutes. Call prep that took thirty minutes of digging through CRM notes, email threads and call recordings takes two. A first-pass contract review that blocked a deal for a week happens the same afternoon. The guide says employees can then spend time on judgment calls, strategy and cross-functional creativity. In her presentation, she should attribute these figures to Anthropic's guide.